Oksana has inherited an Anthropic organization in which a trusted identity provider was registered before the team began managing infrastructure as code. She wants to bring that existing registration under Terraform without creating a second one, since a duplicate name returns 409.

The `anthropic_federation_issuer` resource of the Anthropic Terraform provider (public beta) supports import. A federation issuer is a registered external OIDC identity provider, and it is imported by its ID with the `terraform import` command, for example:

```shell
terraform import anthropic_federation_issuer.example_federation_issuer '<federation_issuer_id>'
```

The first argument is the resource address, made of the type `anthropic_federation_issuer` and the label `example_federation_issuer`, which she swaps for the label in her own configuration. She replaces `<federation_issuer_id>` with the ID of the existing federation issuer.